# Worked example: seats and spend limits for a new team on Claude Enterprise

An Owner of a Claude Enterprise organization is adding a team of 12 Claude Code developers who previously worked through Claude Console. The dollar figures are illustrative.

**Seats.** Only a Primary Owner or Owner adds seats. She clicks the pencil icon under Seats, enters the new seat counts, reviews them, and clicks "Upgrade." The new seats are prorated. She then chooses "Bulk add," since there are several people ("Add member" is the option for one), enters the email addresses, sets the role to User from the choices User, Admin and Owner, and sends the invites.

**Limits.** Enterprise spend limits have three cascading levels, all set by the Primary Owner or an Owner.

| Level | Where | Her setting |
|---|---|---|
| Organization | Global ceiling on monthly spend across all seats and usage | $20,000 |
| Group (RBAC group) | "By group" tab | $4,000 |
| Individual | Spending defaults section, "By member" tab | $300 for one developer |

No user can exceed the organization limits. Console had worked differently, with organization and workspace limits plus per-developer limits in Claude Code workspaces.

**Mid-month.** The developer with the $300 limit is on a consumption seat and reaches it. He cannot use Claude or Claude Code until the next billing period or until an admin raises his limit. The Owner could set it to "unlimited," but all consumption would still be billed.

**Monitoring.** She checks month-to-date spend per member in Organization settings under Usage. Enterprise analytics also report lines of code written, acceptance rate, daily active users, PRs created and lines committed with Claude Code assistance.